`anthropic-ai/sdk` is the Composer package for the Anthropic PHP SDK, the library that lets PHP applications call the Claude API. It runs on PHP 8.1.0 or higher. The standard install command adds Guzzle, the recommended HTTP client, in the same step, with the version constraint `^7`:

```bash
composer require "anthropic-ai/sdk" "guzzlehttp/guzzle:^7"
```